A freelance consultant keeps switching between AI models and can't say which suits long, multi-step jobs. She wants criteria from someone who compares them for a living.

Joe Tustin, Principal Technologist for Applied AI at Cyera, described his approach in Anthropic's case study on the company. "I test as many models as possible," he said. He watches how a model keeps the thread through a task and how it handles arriving at crossroads: "does it take the distraction bait or evaluate when to stop?" His verdict was his own: "Claude holds context, follows instructions, and has been consistent as my daily driver." That remark names no specific version; in the same study, Tustin singles out Claude Opus 5 when discussing how recent a model's training data is.